A nightly Python job uses Claude to reconcile warehouse counts. If the database tool fails, the job should stop at once and not carry on with missing numbers. By default, the Python SDK's tool runner (beta), which executes Claude's tool calls, passes tool errors back to Claude.

Calling `runner.generate_tool_call_response()` inside the loop exposes the results before they are sent. It returns a dict shaped like `{"role": "user", "content": [...]}`.

```python
runner = client.beta.messages.tool_runner(
    model="claude-opus-5-6",
    max_tokens=1024,
    tools=[my_tool],
    messages=[{"role": "user", "content": "Reconcile today's counts."}],
)

for message in runner:
    tool_response = None
    if message.stop_reason == "tool_use":
        tool_response = runner.generate_tool_call_response()

    if tool_response is not None:
        for block in tool_response["content"]:
            if block.get("is_error"):
                raise RuntimeError(f"Tool failed: {json.dumps(block['content'])}")
```

Raising ends the loop. A job that tolerates failures can log the block there and continue, leaving Claude to handle the error.